**Comparing the five ledger connectors in the Small Business plugin**

The connector map in Anthropic's Small Business plugin (repository anthropics/knowledge-work-plugins) describes what each ledger connector holds. These notes state capabilities and are not a ranking. P&L means profit and loss, AR means accounts receivable, and AP means accounts payable.

| Connector | Holds | Lacks or cautions |
|---|---|---|
| MYOB | P&L, AR and AP balances, sales totals, payment terms | No bank or cash balances, no vendor or payee detail, no customer email addresses |
| NetSuite | Full ledger via reports and SuiteQL | None listed |
| QuickBooks | Full ledger | Report traps, documented in `quickbooks-report-traps.md` |
| Xero | P&L, bank transactions, bills, invoices, aged receivables, organisation record, with bill and invoice attachments visible | None listed |
| Zoho Books | Invoices, estimates, sales orders, expenses, purchase orders, customer payments, bank and cash account balances, contacts with a 1099 flag, organisation record | No bill object, bank-transaction feed, journals or report endpoints (P&L, cash flow, aging) |

The map prescribes a response to each gap. A skill that needs data MYOB lacks asks the owner or draws on another source, and it says so. A skill that needs data Zoho Books lacks asks for the export, and it also says so.

Some owners connect two ledgers. Skills then read both, one ledger is named the source of record for totals, and the two are never summed. A parallel rule prevents double counting when a storefront and a payments connector are both connected. An order and its settlement are treated as one sale, revenue comes from whichever connector the owner names as source of record, and the other contributes timing, fees or stock.